Who reviews Safety Cases after a workspace moves to the beta Enterprise Frontier Safeguards (EFS) on Claude Models on Google Cloud (Anthropic managed)? Your team does. A small, specialized group at Anthropic stops reviewing that workspace's new prompts and responses as soon as the change is in effect. The cause is a setting that the Claude Console changes for you when the workspace is saved or created with your storage bucket, and that is never on under EFS: Anthropic Human Review.